**Q: `limited` or `unrestricted` for an env-var vault credential? When is each right?**

Prefer `limited`. On an `environment_variable` vault credential in Claude Managed Agents (beta, header `managed-agents-2026-04-01`), the sandbox holds a placeholder, and the `allowed_hosts` array in `networking` determines which outbound hosts the real secret can be substituted for. Inside the Python `auth` dictionary:

```python
"networking": {
    "type": "limited",
    "allowed_hosts": ["api.notion.com"],
},
```

Limiting domains is strongly recommended for security, since it prevents your key from ever being shared with unauthorized hosts. Choose `"type": "unrestricted"` if the caller reaches domains that you can't list in advance. Either way, the domain must also be allowed at the environment level, and this credential type isn't yet supported with self-hosted sandboxes.